At a recipe app company, several scripts adjust the tools that Claude uses in Slack. The developer asks teammates to note each change in a spreadsheet, and the spreadsheet is always behind.

Claude Tag keeps a record of its own. The tools are grouped in Bundles, which are named sets of access, such as connectors, repositories, plugins, credentials and domains, with optional instructions for Claude. A change to a Bundle records events in the Claude Tag Activity Feed, so the developer can look there when tracing a change instead of relying on hand-written notes.

The reference page Claude Tag Activity Feed events lists the events that a Bundle change records: https://platform.claude.com/docs/en/manage-claude/claude-tag-api/activity-feed-events. The scripts make their changes through the Claude Tag API, which is in beta and available only to Claude Enterprise organizations.